**When is it safe to free the buffer I keep for a previewed message on a Managed Agents stream? Worried about stragglers.**

Free it when the buffered event with the same `id` arrives. With live previews in Claude Managed Agents (beta), the buffered event, such as the finished `agent.message`, is the last thing a connection delivers for that `id`, so no late `event_delta` follows it. A connection also emits at most one `event_start` per `event_id`, which means an entry you created is never announced again on that connection.

Both promises hold per connection, so run one accumulator for each stream you open. There is one case to handle separately: if the turn errors or is interrupted, the buffered event may never arrive. `span.model_request_end` still does, and that is your signal to close any preview left unreconciled.